An export that collects only the `artifacts` array from Claude Enterprise chats can miss a report that Claude wrote. The text is still available through the Compliance API, because Get chat messages returns it within the `content` array of the message. The reports that can behave this way, appearing in `content` and not under `artifacts`, are those from Claude's Research feature.